A warehouse software developer wants an agent that reconciles stock counts, but he keeps stalling on order of work. He has half a prompt, some notes about a sandbox and nothing that runs.

The Claude Managed Agents onboarding flow, started with `/claude-api managed-agents-onboard`, gives him a sequence of four steps:

1. Describe the task: what the agent should do, and whether a person, an event or a schedule kicks it off.
2. Configure the agent: its tools, skills, model and system prompt, drafted from that description as a proposal.
3. Configure the environment: the sandbox where the tools run.
4. Run a session, which is a single run of the agent.

The Console quickstart follows the same arc of describe, agent, environment and session, so he would meet this ordering there too.